**Do I need a differently configured Python client to get US inference on Claude Platform on AWS, or can one call opt in?**

One call can opt in. Create the usual `AnthropicAWS` client from the Python SDK and pass `inference_geo="us"` on the request:

```python
from anthropic import AnthropicAWS

client = AnthropicAWS()
message = client.messages.create(
    model="claude-opus-5-6",
    max_tokens=1024,
    inference_geo="us",
    messages=[{"role": "user", "content": "Hello!"}],
)
print(message)
```

This request to Claude Opus 5.6 runs within US data centers at a 1.1x pricing multiplier. The client reads `AWS_REGION` and `ANTHROPIC_AWS_WORKSPACE_ID` from the environment. Only Claude 4.6 and later models accept `inference_geo`; earlier models return a 400 error. If your organization has a Zero Data Retention arrangement, check that it applies to Claude Opus 5.6 before calling that model.